**Q: Checking my understanding of the P/E chart in S&P Global's earnings-preview-beta skill: the bars are ranked from highest multiple to lowest, and the covered company just lands wherever its P/E puts it?**

Yes. In the earnings-preview-beta report template, the LTM P/E comparison is a horizontal bar chart sorted in descending order by P/E, the price-to-earnings ratio. Color, rather than position, marks the company being previewed: the subject company is navy (#1a1a4e) and competitors are light blue (#85c1e9). The chart's purpose is to show at a glance whether the company trades at a premium or a discount to its peers. The template's `createPEChart` helper does the ordering itself:

```js
companies.sort((a, b) => b.pe - a.pe);
```